`ticket-analyzer`, the example agent in the create-cowork-plugin skill of Anthropic's knowledge-work-plugins repository, gives Claude a five-step analysis process to follow when working through tickets:

```markdown
**Analysis Process:**

1. Read all ticket descriptions
2. Categorize each by type
3. Estimate effort based on scope
4. Map dependencies
5. Rank by impact-to-effort ratio
```

Reading comes first and ranking comes last, with scope as the basis for effort estimates and the impact-to-effort ratio as the ranking criterion.